A developer who builds assistants for her clients' shops wants to know what usually goes wrong when an AI sets up a new small-business owner. Anthropic's Small Business plugin, in the GitHub repository anthropics/knowledge-work-plugins, answers this in its onboarding skill, smb-onboard. The skill's reference file, `small-business/skills/smb-onboard/reference/gotchas.md`, lists five mistakes for Claude to avoid:

1. Skipping the prove-value step, a live demo run after a tool is connected.
2. Asking all five interview questions at once.
3. Saving the business profile without showing it first.
4. Pitching the platform instead of the capability.
5. Recommending a vendor because it is the one the plugin supports.

Each entry explains why the mistake matters and pairs a bad example with a good one, so she can compare her own onboarding flow against all five.